A team runs a fiction-writing app on Claude, and its organization has user profiles on Claude Platform. The support lead wants the team's backend to be told when an enforcement action is taken on one of those profiles, so that a support ticket can be opened without anyone checking by hand.

Organization webhooks are the Claude Platform feature for this. An organization registers webhook endpoints, and those endpoints are for events about enforcement actions on the organization's user profiles.

The developer builds an endpoint in the app's backend, registers it with organization webhooks, and writes the handler that turns an incoming event into a ticket. Neighboring needs use other APIs: the Compliance API retrieves audit and activity data for the organization, and the Usage and Cost Analytics API (in beta) tracks usage and costs.